While reviewing a teammate's workspace settings, Hana notices that the old code is protected against edits but sees nothing about creating or overwriting files. She is about to add a second line for that.

She doesn't need it. The README of the Code Modernization plugin for Claude Code explains that file writes are matched through the `Edit` permission rule. The recommended deny rule therefore covers the `Write` tool as well:

```json
{
  "permissions": {
    "deny": ["Edit(/legacy/**)"]
  }
}
```

A `Write(path)` rule is never consulted, so adding one would change nothing. The leading `/` in the pattern matters too: it anchors the rule at the workspace root, so it refers to the `legacy` folder there. The rule belongs in `.claude/settings.json`, and the plugin's `preflight` command checks that it is present.